**Comparison: three network questions that are easy to confuse in Claude Managed Agents**

"Lock down the network" can mean different things to the people deploying Claude Managed Agents. Three separate questions sit behind the phrase.

**Which hosts can the agent's sandbox reach?** That depends first on where the sandbox runs. A cloud sandbox is the recommendation unless tools must run on infrastructure you control, which is the case for a self-hosted sandbox. In a cloud environment, choose `limited` for `networking.type` and list only the hosts the agent needs in `allowed_hosts` (`allowedHosts` in Java and PHP, `AllowedHosts` in C# and Go). With a self-hosted sandbox, you set the equivalent limits in your own firewall, which does not limit the web tools or the MCP servers an agent declares.

**Which addresses can your organization's requests come from?** This is the job of the IP allowlist, an optional control that an organization admin configures. It suits organizations on the first-party Claude API whose requests originate from fixed public IP addresses under their own control. Collect every address first, since those left off can be locked out.

**Do the settings work the same way on your platform?** Managed Agents is in beta, under the header `managed-agents-2026-04-01`, on four platforms: the Claude API, Amazon Bedrock, Claude Platform on AWS and Claude Models on Google Cloud (Anthropic managed). Amazon Bedrock needs an extra check, because some security settings are unavailable there or start from other defaults. AWS describes what you secure on Bedrock in "Security and IAM roles for Claude Managed Agents".